**`CLAUDE_CODE_ENABLE_TELEMETRY`**

`CLAUDE_CODE_ENABLE_TELEMETRY` enables Claude Code's OpenTelemetry export to a collector of your own. Despite its name, it doesn't control Anthropic's analytics. That distinction matters in a self-hosted environment (public beta on Team and Enterprise plans), where session children send operational telemetry to Anthropic unless it's turned off. Leaving this variable unset doesn't stop that reporting; the general controls such as `DISABLE_TELEMETRY`, set on the runner process that executes the sessions, apply to it instead.